For a CRM sold to car dealerships, a developer is building a form that registers each dealership with Anthropic. She generated the form from a sample response, so it has inputs for whether the dealership is restricted and which programs it belongs to.

Those inputs should go. In a Claude API user profile, the record that identifies one end customer's traffic, three fields are set by Anthropic and stay out of the create request:

- `programs` gives the end customer's status in each Anthropic program that the API reports, such as the Cyber Verification Program. Attribution of requests doesn't use it.
- `enforcement_status` and `enforcement_actions` show restrictions or bans that Anthropic has open on the profile.

The form can display these values from the response, where a profile might show `"enforcement_status": "unrestricted"`. What it may send are `access_type`, `name`, `metadata` and `external_user_details`.